The start-to-start gap is the time from the beginning of one Claude API request to the beginning of the next one that shares its prompt prefix. It is the figure to use when picking the 5-minute or the 1-hour TTL (time-to-live) for prompt caching, because an entry's lifetime counts from the start of the request that writes or reads it. Generation time falls inside the gap. A request that generates for 2 minutes followed by a 4-minute pause gives a gap of 6 minutes, past the 5-minute lifetime.